**Q: I assumed the claude-automation-recommender skill has a built-in catalog of every Claude Code plugin, community ones included. Is that right?**

No. The plugins reference that the claude-automation-recommender skill uses, in the claude-code-setup plugin of anthropics/claude-plugins-official, lists only plugins from the official repository. Its entries include plugin-dev, hookify, frontend-design and the language server plugins such as pyright-lsp. Community plugins are not in that list. For those, the reference gives Claude a separate instruction: "Use web search to discover additional community plugins." Under those instructions, official plugins come from the skill's own reference, and community plugins are found through a web search.